A data engineer keeps his pipeline code on a VM he set up himself. Whenever he wants Claude's help, he copies files to his laptop, has them edited there, and copies them back. Twice now he has overwritten a newer version.

The copying is unnecessary with Claude Code's SSH execution environment. An execution environment is the machine where Claude edits files and runs commands. With SSH, that machine is a remote one the user can log in to over SSH, such as a dev box or his own VM. He works from the Claude Code desktop app, in an SSH session, and Claude works on the code that lives on the VM. The desktop app is where he types prompts and sees results, while the edits and test runs take place on the remote machine.